A customer survey analyzer's front-runner had cleared every earlier test on the Claude API, then scored under the agreed quality threshold in the closing run. The developer is tempted to ship it on its past record. A measured latency search, which weighs many speed changes on an eval, doesn't allow that: being chosen is no guarantee of surviving the final re-run. A result loses its place there by failing the quality bar, or by failing the limit on the second wait (a second wait measure held to a limit alongside the chosen one). The slot goes to the next setup in the result's tied set, or to the next eligible configuration, meaning one that clears the bar, holds that limit and sits within the cost limit. The replacement is then re-run itself before its numbers are reported.